**Hiding buttons and redrawing the interface in Zoom Client View**

Redrawing the meeting interface of the Zoom Meeting SDK Web Client View with new options, such as `lang: 'de-DE'`, is the job of `reRender` on the global `ZoomMtg` object. Individual elements are toggled with a `show` flag set to `true` or `false`. The callout button answers to `showCalloutFunction`, the join audio button to `showJoinAudioFunction`, the invite button to `showInviteFunction`, and the meeting header to `showMeetingHeader`.

```javascript
// Show/hide invite button
ZoomMtg.showInviteFunction({ show: true });

// Re-render with new options
ZoomMtg.reRender({ lang: 'de-DE' });
```